Asking Claude on a phone, "Help me talk with someone who speaks French," brings up a card that lists two languages. The user checks both, taps one if it needs changing, lets the other person know that AI is translating and that a text record will be saved in the user's chats, sets the phone between the two speakers, and taps "Start." These steps begin live translation, the in-person translation beta for Pro, Max, and Ultra plans in Claude for Android and Claude for iOS (iPhone only).